**Confirming that reasoning survived a model change**

A 200 status cannot tell you whether earlier `thinking` blocks reached the new model, since switches that drop them succeed too. The Claude API showed retention on 2026-11-25 for Claude Opus 5.5 blocks sent to Claude Fable 5.2, and on 2026-10-14 for Claude Sonnet 5.5 blocks sent to Claude Opus 5.5. Claude Opus 5 and Claude Fable 5 blocks are likewise retained by Claude Fable 5.1. In all of these cases the evidence is one value: `input_transformations` is `[]`.